**Claude Code stopped a plugin update with `Invalid git URL`. Why is it judging my address instead of letting git try?**

Claude Code checks every git address before it runs git, whether you are adding a marketplace, installing a plugin, or running an update. It refuses an address when the protocol is one it doesn't support, and also when git could read the address as naming a different server or folder than the one it shows.

Read the text that follows the address in the error, because it names what to change. Rewrite the address as instructed and run the command again. A refusal that says `is blocked by enterprise policy` instead is a different case and comes from your organization's settings.